**A refused `http://` token endpoint at `*.localhost` in Claude Code**

If Claude Code declines to send an MCP OAuth token request to a plain HTTP endpoint under `*.localhost`, the installed version can explain it. The v2 runtime's exempt addresses currently cover `localhost`, `*.localhost`, `127.0.0.1`, and `::1`, where a token endpoint doesn't need HTTPS. Older releases left the wildcard form out and refused `http://` token endpoints there. That refusal applied to versions before v2.1.348.